**Troubleshooting: Python cannot find `openpyxl` or `pandas` in the Excel demo agent**

*Applies to:* the Excel-specialized agent in `excel-demo/agent` of the anthropics/claude-agent-sdk-demos repository.

*Symptom:* A Python script in the agent folder cannot import one of the two packages that the agent's setup provides. These are `openpyxl`, which creates and edits Excel files with formulas and formatting, and `pandas`, which handles data analysis and manipulation.

*First check: is the environment active?* Both packages are installed in a virtual environment, an isolated set of Python packages that is stored in the `.venv` directory. The environment must be activated before it is used. Change into the agent folder and run:

```bash
source .venv/bin/activate
```

Try the script again. The command `deactivate` turns the environment off, so if you ran it earlier, you need to activate once more.

*Second check: do the dependencies need reinstalling?* If the import still fails with the environment active, reinstall the packages. Activation comes first and installation comes second:

```bash
source .venv/bin/activate
pip install -r requirements.txt
```

*Which file to look at:* The list of Python dependencies is `requirements.txt`, the file that the `pip` command above reads. The folder's `CLAUDE.MD` file has a different job, which is to hold the instructions for the Excel Agent. Open `requirements.txt` for a question about packages and `CLAUDE.MD` for a question about what the agent has been told to do.